**Worked example: drafting the Core Idea page for an enzyme project**

Suppose a biochemist had planned to mutate one enzyme and then worked through the Intuition Pumps for Scientific Problem Ideation skill in Anthropic's bio-research plugin. Intuition pumps are systematic prompts for generating ideas, and Pump #1, Make It Systematic, suggests measuring kinetic parameters across an entire enzyme family instead. This fits the skill's "Systematic Over One-Off" principle, which says high-throughput and systematic approaches often reveal more than single observations.

Page 1 (Core Idea) of the skill's Problem Ideation Document asks her for six items:

- **Title:** She gives the project a concise name.
- **The Question:** She states the biological question, here how kinetic parameters vary across the family.
- **The Approach:** She must specify perturbation, measurement or computation, and then logic or technology. Applying existing measurement tools in a novel way counts as measurement logic, while creating a new measurement capability counts as measurement technology.
- **What's Novel:** She names the unique angle.
- **Why It Matters:** She describes potential impact as generality × learning, or as technology development.
- **Intuition Pump(s) Used:** She records Make It Systematic.

Either classification is legitimate under "Balance Logic and Technology," the principle that novel biology can come from new tools or from clever application of existing ones. She can also test the draft against "Dynamic Over Static," which notes that biological systems are dynamic and asks how process can be captured rather than a snapshot.